**Q: For payables in QuickBooks, surely cash-flow-snapshot just reads the AP aging summary in one call?**

It never uses that summary. The cash-flow-snapshot skill in Anthropic's small-business plugin rules it out because the accounts payable (AP) aging summary nets vendor credits and goes negative.

AP is read in two calls instead. The balance sheet's A/P line gives the total. The timing of what leaves comes from `qbo_accounting_get_ap_aging_detail` with `due_before` set to the forecast horizon, the period that the forecast covers. Its rows are bucketed by due date and credits are kept apart. The `due_before` limit is needed because an unconstrained detail call overflows.

QuickBooks also supplies accounts receivable aging, recurring costs and the balance sheet.